A computer science student named Rafael copies a sample into his capstone project, which uses the Zoom Cobrowse SDK. His credentials are set, yet the copied code finds nothing. Looking closer, he sees that it reads `SDK_KEY` and `SDK_SECRET`, names that appear nowhere in his configuration.

These are aliases. The Zoom plugin's Cobrowse SDK reference, in the `anthropics/knowledge-work-plugins` repository, notes that some samples use the shorter names in place of the standard `.env` keys, and it advises normalizing them internally, so that the application works with one consistent set. The mapping is simple: `SDK_KEY` corresponds to `ZOOM_SDK_KEY`, the SDK identity, and `SDK_SECRET` corresponds to `ZOOM_SDK_SECRET`, used for SDK auth signing. No new credentials are needed. Rafael changes the sample to read the standard names, and the rest of his project keeps using them.